`ClaudeExample`, found under `Examples/ClaudeExample` in the Claude for Foundation Models repository, is a complete working program for this beta Swift package, which lets Apple's Foundation Models framework use Claude. It is a command-line target that you can run, and it streams one chat turn to the terminal. Adding the `--search` flag turns on server-side web search for that turn. The host has to run macOS 27.